Scheduled deployments in Claude Managed Agents can carry a budget, and each session that the deployment fires receives a copy of it as its spend cap. The update rules are looser than for a budget on an individual session. A deployment budget may be cleared and later re-added, whereas a session budget can be set only at session creation and is gone for good once removed.